A logistics company sets up agents from two codebases, a Python prototype and a Java production service. After an SDK upgrade the Python script still works, but the Java code that switches individual tools on and off needs rewriting.

The split comes from how Claude Managed Agents SDKs model `configs`, the per-tool overrides of `agent_toolset_20260401`. Each entry now belongs to a union with one type per built-in tool. Python, TypeScript and Ruby dicts or hashes containing just `name`, `enabled` and `permission_policy` are unchanged:

```python
{"name": "web_fetch", "enabled": False}
```

In Go, Java, C# and PHP, `configs` is the union itself, so every entry must be built from its per-tool type. The Java service uses this form, with the tool's settings in place of the dots:

```java
.addConfig(BetaManagedAgentsWebFetchToolConfigParams.builder()...build())
```

Code written against an SDK where all tools shared one config type must update how it constructs entries.